**What role do I need before I can use the Claude Admin API? I'm a developer in our Console org.**

The `developer` role isn't enough for the two admin credentials. In a Claude Console organization, only a member with the `admin` organization role can create a Console Admin API key (the kind that starts with `sk-ant-admin...`) or sign in with the `org:admin` scope to get an access token. Developers can use the playground and manage API keys, while admins can also manage users.

The Admin API, which manages members, workspaces, invites, and API keys programmatically, also accepts a personal or service account key scoped to the organization. Such a key carries only the permissions of its linked account. Claude Enterprise organizations follow a different path and use an Enterprise Admin API key.